# Glossary of Claude Features

The definitions below follow Anthropic's Claude product overview and are grouped by purpose.

**Carrying context forward**

- *Memory*: remembers context from past conversations.
- *Projects*: keep context, instructions and files organized by project.
- *Instructions for Claude*: preferences that a user sets once and that apply across every conversation.

**Extending Claude**

- *Skills*: abilities that a user teaches Claude, records and shares with a team. Claude repeats a saved skill the user's way.
- *Plugins*: additions from the marketplace that extend what Claude can do.
- *Custom plugins and MCPs*: ones that users build themselves, a category that includes local desktop extensions.

**Running work**

- *Quick answers or long tasks*: a user can ask something brief or hand off a long, complex task, which keeps going after the laptop is closed.
- *Parallel tasks*: several tasks run with Claude simultaneously.
- *Scheduled tasks*: work that Claude performs again on a schedule of the user's choosing.
- *Voice*: speaking to Claude in place of typing.

**Receiving results**

- *Finished, editable work*: polished files that can be edited and are ready for the user's review.
- *Artifacts*: designs, slides and documents that are shareable and on-brand. The user either edits them directly or tells Claude what to change.
- *Interactive visuals*: charts, diagrams and other interactive visuals that are built right in the conversation.

Anthropic summarizes the continuity features under the heading "You don't need to start over," where it says that Claude "keeps context, projects, and preferences, repeats a saved skill your way, and runs a scheduled task without being asked."